# Workshop handout: before the Claude API lab starts

Today's lab uses `claude-api`, an open-source Agent Skill that gives Claude reference material for the Messages API and Claude Managed Agents (beta). Find the group that matches your setup.

**Group 1: you work in Claude Code.** Skip installation, because the skill is bundled. It becomes active by itself in a project that already imports an Anthropic SDK, and also when you ask Claude for help building something with the Claude API. To call it explicitly, type:

```text
/claude-api
```

**Group 2: you use another environment that supports Agent Skills.** Pull the skill from the Anthropic skills repository:

```bash
npx skills add https://github.com/anthropics/skills --skill claude-api
```

**Group 3: you want it as a Claude Code plugin.** Register the marketplace first and install second:

```text
/plugin marketplace add anthropics/skills
/plugin install claude-api@anthropic-agent-skills
```

The two names differ. The marketplace is added as `anthropics/skills`, while the plugin identifier is `claude-api@anthropic-agent-skills`. You can also hand the job to Claude Code with the sentence "Install the claude-api plugin from the anthropics/skills plugin marketplace".

**Everyone: open your project.** There is no language setting to fill in. The skill examines project files and loads the matching documentation: a `go.mod` points to Go, a `requirements.txt` to Python, and a `tsconfig.json` to TypeScript. If your project combines languages, expect Claude to ask which one applies.